**Q: My messages are append-only and my system prompt never changes, yet Claude cache hits fall off whenever my router bumps the effort level or swaps a tool. I thought only the text mattered?**

Request settings matter as well. On the Claude API, changing the tools, the thinking configuration, the effort, or the model between requests invalidates some or all of the prompt cache, the stored prefix that lets later calls skip reprocessing. Tool definitions are themselves part of that prefix, along with the system prompt and prior messages.

For calls that are meant to share a cache, keep the model and its settings fixed, and keep adding only to the end of `messages`. Afterward, `usage.cache_read_input_tokens` in the response shows whether a call read from the cache.